Written procedures for prompt reporting are mandatory when an institution takes part in human subjects research that the Department of Health and Human Services conducts or supports, according to the NIH/FDA protocol template in Anthropic's clinical-trial-protocol skill. The procedures must ensure that the Institutional Review Board, the appropriate institutional officials, and any supporting department or agency head hear promptly of any unanticipated problem involving risks to subjects or others. Section 8.4.2 of the template attributes this requirement to 45 CFR 46.103(b)(5).